A calendar reminder at a wine importer reads: "Friday, use the link the vendor emailed last week." The vendor makes a Claude-based email triage tool. The importer has two Claude organizations, one per region, and intends to apply from each.

Both parts of the plan need changing. A vendor's link to the Verification Portal, Anthropic's site for applying to programs such as Enterprise Frontier Safeguards (beta), lasts about an hour, so last week's link won't serve on Friday. The importer should collect its company details first and request a new link when it's ready to apply.

It also applies once, for the whole company. With more than one Claude organization, it chooses the one that applies before opening the link. The person applying needs the Organization Admin role in that organization and in each organization already linked to it in the portal.